Section 10 of the GNU General Public License v3.0 ends with a ban on further restrictions: a licensee may not impose any on the exercise of rights that the License grants or affirms. Two examples are given. One is charging a license fee, royalty or other charge for exercising those rights. The other is initiating litigation, including a cross-claim or counterclaim in a lawsuit, alleging that a patent claim is infringed by making, using, selling, offering for sale or importing the licensed Program or any portion of it. The text appears for FFmpeg 7.0.2 in THIRD_PARTY_NOTICES.md of anthropics/skills.